Marisela drives a delivery route four days a week and has run out of things to listen to. She does not have a title in mind. She only knows that she wants something tense and atmospheric for the long stretches of highway, and she would like to hear a sample before choosing.

The Audible connector in the Claude marketplace fits this need. It is an add-on that links Claude to Audible, and its listing describes its purpose as getting audiobook recommendations and previews from Audible. Because requests can be made by genre, mood, topic "or anything else that comes to mind," Marisela does not need an author or title to start.

She opens the Audible listing, selects "Add to Claude," and then asks for a suspenseful audiobook suited to a long drive, along with a preview.